A plain text message to Claude can be written in a short form or a long form with the same meaning. The long form, `[{"type": "text", "text": "Hello, Claude"}]`, is an array of typed content blocks, here a single `text` block. The short form is just the string `"Hello, Claude"`, which stands for that one block. Both are valid values for an input message's `content` field in the Messages API, including requests inside a Message Batch.